**Copy it before you close the window**

Fatima runs on-call operations. She wants her monitoring tool to start an investigation whenever errors cross a threshold, so the tool needs a credential for starting the job.

A Claude Code cloud scheduled task with an **API** trigger does this. The task gets its own endpoint, and an HTTP POST with a bearer token starts a run. In the **New scheduled task** dialog she selects **API** in the **Trigger** row and fills in the rest.

The step to watch comes right after she clicks **Create**. The **API token** dialog opens and shows the token only once, so she has to copy it before closing the dialog. Fatima copies it and saves it in the monitoring tool's configuration first. A new token can be generated later. Cloud scheduled tasks in Claude Code are in research preview, and the API surface may change.